**Q: In a binder-gauntlet dossier, the predictors used for checking agree with the ones used for design. My instinct is that this isn't true replication, since they probably learned from the same data. Am I being too cautious?**

Your instinct matches the caveat that Anthropic's binder-gauntlet skill, which designs and checks de novo miniprotein binders, gives Claude for its dossier. The wording in `references/honest-limits.md` is: "Every number in sections 1–5 is a structure predictor's opinion. The predictors used here and in design were trained on the same public structure database, so their agreement is correlated evidence, not independent replication." Shared training data is the stated reason. Read the values in dossier sections 1–5 as predictions, and do not count agreement between the checking and design predictors as a second, independent result.